**What's the catch with a plain `match` loop over session events?**

*My prototype for Claude Managed Agents (Rust, beta) asks for approvals and runs custom tools right inside the match arms. Before I build on it, what weakness should I know about?*

It answers one call at a time. Take an arm like this, where `approve` and `confirm` are your own helpers:

```rust
Event::AgentToolUse(call) if call.evaluated_permission == Some(Permission::Ask) => {
    confirm(&call.id, approve(&call.name, &call.input)).await?;
}
```

Until `approve` returns, the loop can't get back to `stream.try_next()`, so it reads no new events. A slow custom tool run inline holds it up in the same way. To keep the loop reading, move slow tools and approvals into `tokio::spawn`, or into `spawn_blocking` when the code blocks.